An escape-room company tested its Claude hint-giver carefully, then saved one line in a notes file: the identifier of the configuration. Weeks and several prompt edits later, the developer wants Saturday's tournament to run on exactly the setup that was tested, and has no record of which revision that was.

In Claude Managed Agents (beta), the agent is a versioned config, so two values are worth saving after `POST /v1/agents`: `agent.id` and `agent.version`. Every later session, meaning every run, reuses the ID. The ID alone, passed as a string, selects the latest version. Pinning a session to one exact version takes both values, in the object form of the `agent` field on `POST /v1/sessions`:

```
agent: {type: "agent", id, version}
```

Here `id` and `version` are the stored values. His setup step should write both to config, so tournament sessions can be pinned.